A data scientist at a used-car marketplace tries prompt variations in a notebook all afternoon. She has been asked to experiment only after hours, because her calls eat into the prioritized throughput that the buyer-facing chat depends on.

A parameter replaces that rule. The marketplace holds an existing commitment for Priority Tier, the legacy service tier whose requests the Claude API prioritizes over all others, and Messages API requests use that capacity by default when it is available. Setting `service_tier="standard_only"` restricts a request to standard tier capacity. With the Python SDK:

```python
import anthropic

client = anthropic.Anthropic()

message = client.messages.create(
    model="claude-opus-4-8",
    max_tokens=1024,
    messages=[{"role": "user", "content": "Describe a 2018 hatchback in two lines."}],
    service_tier="standard_only",
)
print(message.usage.service_tier)
```

Her notebook calls then leave the Priority Tier capacity untouched and get the standard tier's best-effort availability. The setting matters to organizations that already have a commitment, since new ones are no longer sold.